**"Migrate team design systems" in Claude**

"Migrate team design systems" is the option on the Artifacts page in Claude for moving design systems out of standalone Claude Design at claude.ai/design, which Anthropic said on October 8, 2026 would stay open until December 14. One migration brings over every design system in the organization. The originals stay unchanged in the standalone version until it closes.